**Showing how far past the window a session is**

Kwame wants his data-analysis agent to warn users when a conversation has outgrown its window and to say by how much. He was about to subtract token counts by hand.

The TypeScript Agent SDK supplies this in `SDKContextUsage`, the structured `/context` report (exported from v0.3.232). The `over_limit` object is present only when `total_tokens` exceeds `raw_max_tokens`, so its presence is the signal. Inside it, `tokens_over` is the amount over.

```typescript
import type { SDKContextUsage } from "@anthropic-ai/claude-agent-sdk";

function warn(usage: SDKContextUsage) {
  if (usage.over_limit) {
    console.log(`Over by ${usage.over_limit.tokens_over} tokens (${usage.over_limit.kind})`);
  }
}
```

The `kind` value is `"hard_limit"` or `"compaction_window"`. Kwame should word his warning carefully, because `kind` records how Claude Code resolved the window. It does not say whether the API accepts the next request.